Tenants' meter readings arrive monthly at a small utility reseller. The agent that checks them exists, so does its environment, and the developer needs the shortest call that begins one month's run. In Claude Managed Agents that run is a session, started in the TypeScript SDK with three fields:

```typescript
const session = await client.beta.sessions.create({
  agent: { type: "agent", id: agent.id, version: agent.version },
  environment_id: environment.id,
  async_tools: { type: "enabled" },
});
console.log(session.id, session.status);
```

`agent` points to the existing agent by ID and version, `environment_id` points to the environment, and `async_tools` is set to `{ type: "enabled" }`. The `model`, `system` and `tools` settings are absent here because they are set on the agent object. The awaited result provides `session.id` and `session.status`. Keep `session.id`, because sending a user message with `client.beta.sessions.events.send` takes it as the first argument.